**I expected Claude's reply in the TypeScript SDK to be a string, but `message.content` clearly isn't one. What does a minimal request-and-print look like?**

In the Anthropic TypeScript SDK, `message.content` holds content blocks, each with a `type`. You walk through them and read `text` from those whose type is `"text"`. Here is a full request to `claude-opus-5-6`:

```typescript
const client = new Anthropic();

const message = await client.messages.create({
  max_tokens: 1024,
  messages: [{ role: "user", content: "Hello, Claude" }],
  model: "claude-opus-5-6"
});

for (const block of message.content) {
  if (block.type === "text") {
    console.log(block.text);
  }
}
```

The request passes three things to `client.messages.create`: `max_tokens`, the `messages` array with one user turn, and the `model`. The call is asynchronous, so `await` it. Keep the `block.type === "text"` check before you access `block.text`.